**Keeping a skill's folder and identifier the same**

An Agent Skill is a folder containing a `SKILL.md` file, and the folder's name has to appear again inside that file. If the folder is called `roll-dice`, the skill's short identifier must also be `roll-dice`. Renaming the folder therefore means editing the identifier to match. The identifier is written in the frontmatter, the section between `---` lines that opens `SKILL.md`, in the field called `name`, as in `name: roll-dice`.